**Unrequested workflow runs in Managed Agents 0.20.0**

As many as 1,000 agents can be started by one workflow run on self-hosted Claude Managed Agents 0.20.0, and nobody has to ask for the run. Operators who keep dynamic workflows enabled, which is the default, should therefore put a limit on each run's spending. To find the agents that can launch a run on their own, look at each agent's `multiagent` type: the value to look for is `multiagent_20261001`.